**Q: If my Clinical Trial Forecast run has web search turned on, the trial records get built from search results, right?**

Not necessarily. In Anthropic's anthropics/life-sciences repository, the skill's sources reference (clinical-trial-forecast/reference/sources.md) builds registry facts from web search results only when three conditions hold together: the run has no registry connector, it has no web fetch, and it may use web search. A run with an allowed registry connector or web fetch gets its records through that route instead. When web search does stand in for the registry, it supplies the facts as well as it can, everything built this way is marked, and the forecast report says so.